**Removing `thinking: {type: "disabled"}` and its three follow-up edits**

`thinking: {type: "disabled"}` switches thinking off on Claude Opus 5 at effort `high` or lower. Claude Fable 5.2 always runs adaptive thinking and returns a 400 error for the setting at every effort level, so delete it. Three edits follow:

1. Choose lower effort levels to hold down token spend.
2. Reconsider `max_tokens`, which covers thinking as well as response text.
3. Select content blocks by `type`, because `thinking` blocks come first in the response.